Two projects in the same Claude Platform organization can keep their API resources apart by each using its own workspace. The separation holds because a Claude API request never spans workspaces: it executes in one and can't access anything held in another. Requests made at the organization level, such as calls to the Admin API, fall outside that one-workspace rule. For all other traffic, the request's workspace sets the limit of its access.